Why would a script still read `credential-exposure` with a hyphen when another client sees `credential_exposure`? The difference is the beta header. From December 14, 2026, the day the Plugins API for Claude Enterprise organizations came out of beta, any SDK or `ant` CLI release that still sent `ce-plugins-2026-09-01` got hyphenated values in the `content_scan.reason` response field. Leaving the header out produced underscores. Comparisons written against these values should be checked first, and the SDK or CLI upgraded afterward.